`channelsEnabled` is a Boolean Claude Code setting, valid only in managed settings, that allows channels for an organization when it is `true`. Channel plugins can push messages into Claude Code sessions. A value of `false` is the same as leaving the key unset, and then the account decides: channels are blocked on claude.ai Team and Enterprise plans and on Anthropic Console accounts with managed settings, and allowed on Pro, Max and Ultra plans and on Console accounts without managed settings.

```json
{
  "channelsEnabled": true
}
```